# Design note: user preference versus enforced limits on web access

In Claude Desktop on third-party (3P), two layers restrict the built-in Web Search and Web Fetch tools, and they give different guarantees.

**The user layer.** Each user can set a web tool to **Always ask** or **Blocked** for their own sessions. This suits personal caution. It can't serve as policy, for two reasons. The user can switch it back whenever they like. **Blocked** also takes away only that tool, while shell commands and browser tools go on reaching what the configuration permits.

The user layer has a side effect on automation. When a scheduled task in the Claude tab runs on its schedule in **Auto** and calls a tool that the user set to **Always ask**, Claude Desktop declines that call and the run proceeds without the step. This holds when the user chose the value and the administrator's configuration did not.

**The administrator layer.** Enforcement for everyone comes from listing the tools in `disabledBuiltinTools`. Removing them doesn't settle what the shell can reach, which depends on `allowedEgressHosts`, the egress allowlist.

| Path | With web tools removed and `allowedEgressHosts` empty |
| - | - |
| Commands in the agent's sandboxed shell | No host, except those a plugin declares for its command-line tool |
| Shell commands in Code sessions where Claude Code's sandbox doesn't run | Any host the network allows |
| Local files | The agent can read them, write them and run code against them |
| Provisioned MCP servers | The agent can call them |

Web Fetch that is routed through the organization's own MCP server isn't removed by the `"WebFetch"` entry, so a deployment with that routing still has the tool.